**Help desk ticket: blocked grant on a CMEK key for Claude Models on Google Cloud**

*Reported by Devraj.* I am setting up a customer-managed encryption key (CMEK) for Claude Models on Google Cloud (Anthropic managed). The Google Cloud KMS key exists, but I can't grant Anthropic's service account access. A coworker forwarded an email with another address to try. I am also unsure which prerequisites cover my product.

*Reply from the platform team.*

Do not use the forwarded address. One principal is valid, and addresses received by email or chat are never to be used:

```text
anthropic-cmek-client-us@gcp-anthropic-cmek-clients.iam.gserviceaccount.com
```

In the console it goes into **New principals** as written. With gcloud it takes a prefix:

```text
--member="serviceAccount:anthropic-cmek-client-us@gcp-anthropic-cmek-clients.iam.gserviceaccount.com"
```

For the block itself, find out whether your Google Cloud organization enforces domain restricted sharing, which is the constraint `constraints/iam.allowedPolicyMemberDomains`. Where it is enforced, it blocks the grant to Anthropic's service account. You can add a project-level exception, or you can allow Anthropic's Cloud Identity customer ID. Contact Anthropic to obtain that ID.

As for prerequisites, follow the ones written for Claude Platform together with those that name no product. That includes having a workspace that retains data. Two details are particular to Claude Models on Google Cloud (Anthropic managed): you need the `roles/claude.admin` IAM role instead of Organization Admin, and you open the Claude Console from Google Cloud.

*Resolution note from Devraj.* The constraint was enforced in our organization. After the project-level exception was added, I granted access to the address above and discarded the emailed one.